Retrieving information about the organization tied to an API key is a single read request in the Claude API. The request is authenticated with the key, and the response describes the organization associated with that key. The beta endpoint that does this is named Get Current Organization, and its method and path are `GET /v1/organizations/me`.